**A retry that waited too long in a queue**

Consider an application that queues refused Claude requests and retries them ten minutes later. By then, more than 5 minutes have elapsed and the refusal's token is no longer redeemable, so the retry has to be sent with no token attached. Including it anyway triggers the expiry error of the fallback credit beta (`fallback-credit-2026-07-01`), a 400 `invalid_request_error`:

```text
fallback_credit_token: has expired; retry without it
```